**Troubleshooting: an unexpected `code_execution_tool_result` block after a web search**

*Symptom.* A Claude API request declares only web tools, for example `web_search_20260318`, and never lists `code_execution`. The response nevertheless contains a block of type `code_execution_tool_result`, and the parser either doesn't recognize it or fails while looking for `stdout`.

*Cause.* A `code_execution_tool_result` block holds code execution output. It can show up whenever another tool in the request names code execution in its `allowed_callers`, and `web_search_20260209` and the versions after it do that by default.

These same versions include dynamic filtering, in which Claude writes and executes code that filters search results before they reach the context window, for higher accuracy and better token efficiency. The feature is part of web tool versions dated `_20260209` or later and turns on by itself on Claude 4.6 and later models, Fable and Mythos among them. Neither a beta header nor a separate `code_execution` declaration is required, so the absence of both from your request does not rule out code being run.

*The missing field.* The block may contain an `encrypted_code_execution_result`. That object has `encrypted_stdout` where a parser might expect `stdout`.

*Fix.* Add a branch for `code_execution_tool_result` to the response handler, separate from any branch for `bash_code_execution_tool_result`. Inside it, check whether the content is an `encrypted_code_execution_result`, and do not require `stdout` in that case.